**Creating custom subagents in Claude Code**

Custom subagents in Claude Code can be created by asking Claude to write them. A subagent is an isolated assistant that handles a delegated task in its own context window and returns a focused summary. A custom one is made for a particular workflow, such as code review or documentation generation, and Claude can do the writing on request.